Having a Claude account doesn't by itself give access to an outside calendar or issue tracker, because each of those services is operated by its own provider, which can ask for a separate account or a paid plan. A person who wants Claude to work with such a service therefore needs an account there, in addition to being signed in to Claude at claude.ai or in the Claude desktop app. These are the requirements for adding a connector. Some connectors shorten the process by allowing sign-up with the Claude account during the connection.